# Claude Code in Action: what the course covers

Claude Code in Action is a Claude Academy course, found at academy.claude.com/courses/claude-code-in-action. Its subject is how to run long, hands-off Claude Code sessions and trust what they produce. The course has 9 lessons and 1 quiz, takes about 1 hour, and awards a completion badge.

The material falls into four parts. Steering covers how to scope and direct a long session. Configuring covers writing instructions that Claude actually follows and enforcing the rules that cannot be skipped. Automating covers handing repeat work to hands-off and scheduled runs. Verifying covers checking what came back when no one was watching, and then sharing a setup that has earned trust.

One decision taught in the steering part is how closely to supervise a piece of work. Claude Code can be steered hands-on, with the developer directing the session as it goes. It can also be given autonomous goal and loop runs, in which the developer is not guiding each step. The course teaches how to choose between these two ways of working.

The stated outcome is practical. A developer who finishes Claude Code in Action should be able to point Claude Code at hours of work, walk away from it, and later check what it did with confidence. That takes Claude Code past the quick task: steering and configuration prepare the session, automation hands the work off, and verification examines the result.